**Claude Tag AWS role connection**

An AWS role connection in Claude Tag lets Claude sign in to an IAM role in your AWS account using a short-lived identity token. Once signed in, Claude calls AWS with that role's permissions. Claude stores no access key for this. Each token carries the name of your organization and of the agent behind the request, where an agent is Claude's identity in one Slack channel. Your role's trust policy determines which of those tokens AWS accepts.